The remove icon on a plugin in the Claude for Government **Plugins** card is how an administrator withdraws that plugin: click it, then save the change. Claude for Government stops delivering the plugin. Claude Desktop removes it for members who have it the next time the app syncs the organization's plugin list, which happens at startup and periodically while it runs. There is one exception: Claude Desktop versions earlier than 1.46388.1 keep the plugin, hooks included, until the member removes it.